`open_file` and `uploaded_file` are the two resource types in the Claude Office add-in's `access_policies` setting, and they differ in reach. Every action slug can be scoped to `open_file`, the open document, while `uploaded_file` is evaluated only for `file.upload`. A statement with no resource works with any slug. Scoping to `open_file` has a side effect: the named feature stays off, whether or not the document matches, until the add-in has read the open document's sensitivity label. If the label can't be read, the feature remains off.